**Three "what happens later" scenarios for the self-hosted Claude Managed Agents server chart**

Some choices made while installing the `cma-server` Helm chart of self-hosted Claude Managed Agents on Kubernetes only matter afterward. The scenarios below start from this complete `cma-server-values.yaml` for a new install, where the registry, database address, and version are samples:

```yaml
earlierNames: false   # a new install
release: 1.2.3
image:
  registry: us-docker.pkg.dev/my-project/cma
database:
  url: host=10.20.0.5 port=5432 user=cma_server dbname=cma_server sslmode=require require_auth=scram-sha-256
environments:
  - name: default
    namespace: cma
```

The `require_auth` parameter belongs in the URL when the database stores passwords as SCRAM and is dropped otherwise. The chart is installed with:

```bash
helm install cma-server kubernetes/server/chart --namespace cma-server -f cma-server-values.yaml --wait
```

**Minutes later: the first attempt fails.** Run `helm uninstall` for that release before trying `helm install` again. A successful run creates the `default` environment and stores its key in the Secret `cma-environment` in the `cma` namespace. The log of `job/cma-server-environment-default` in the `cma-server` namespace then shows a line beginning `filled Secret cma/cma-environment`.

**Weeks later: a setting must change.** The `release` line matters now. It sits at the top level and equals the version used to tag the images. Leaving it out causes no trouble at install time, yet the chart rejects any later `helm upgrade`, even one that touches a single setting.

**Months later: the database is restored.** The credentials that the server stores are encrypted with `CMA_STORE__CREDENTIALS_ENCRYPTION_KEY`, and the restored database needs that key. Print it during the install with `echo "$ENCRYPTION_KEY"`, the shell variable that holds the generated value, and keep a copy outside the cluster.